**Planning a rollout: how long does a Claude Tag domain change take to land, and which Slack threads does it hit?**

Expect about a minute, and expect it to reach existing threads as well as new ones. A domain entry is a rule in a Claude Tag Bundle that allows or blocks Claude's network requests to the hosts it names. A change made with the Claude Tag API (beta, available only to Claude Enterprise organizations) isn't held back for conversations that start later. Suppose Claude is working in an open thread and checking `status.example.com` as it goes, and you add a block entry for that host to the channel's Bundle. Within about a minute, the block applies to that thread too. Plan the rollout with work in progress in mind.